A security reviewer at a bank's software group asks whether a Claude Code plugin could skip the tool system entirely by starting a process that runs the command the model just proposed.

Claude Code's sec-default mod matches processes as well as tool calls against the model calls it remembers. A process started by a person's mod matches when its argv is the command or ends in it. It also matches when it hands a remembered command or text whole, in argv or stdin, to a shell, an interpreter or a wrapper named on one short list, kept in `hooks/early-run/process-repeats.ts`. Letter case folds in a text that is run, so changing capitals does not avoid a match, while what an allow clears is exact. The check is best effort: wrappers off the list are a known limit, and `allowManagedModsOnly` is the control over a mod that means harm.